**What the 1.25× and 2× input multipliers refer to**

Paying 1.25 times the normal input rate keeps a processed prompt prefix on the Claude API's servers for five minutes, and paying 2 times the rate keeps it for one hour. In return, calls that repeat exactly the same prefix reprocess those tokens at a small share of the input price, with the share varying from model to model. If the prefix changes, the discount is lost. These two multipliers are the write prices of prompt caching.